Retrying the scheduled merchant digest in Anthropic's commerce-agents repository never applies a change, although a repeated run may stage one. This matters because the scheduled-digest README advises letting the exit status drive retries, which means the job may run more than once. The limit has two causes: nothing is approved when the session begins, and the config that `run_morning_digest.py` builds leaves on the setting `require_host_approval`.